**Worked Example: Preparing for a Prospect Meeting with Meeting Prep Agent**

Consider an adviser who has a meeting scheduled with a prospective client and who uses the Meeting Prep Agent plugin from the Claude marketplace. In this example the work happens in a managed-agent session where no Office app is open. Three of the plugin's components match the needs that come up.

The adviser first wants to walk in informed. That need matches meeting-prep-agent, whose description covers prospect meetings as well as client meetings. The briefing pack that it builds ahead of the meeting brings together relationship history from the CRM, holdings and recent activity, and market context, along with a suggested agenda.

Next comes the pitch itself. Since the person across the table is a prospective client, the relevant component is investment-proposal, which is meant for pitching new clients. It creates a professional investment proposal that explains the firm's approach, lays out a proposed allocation, describes expected outcomes and states the fee structure.

Finally, suppose the adviser also wants a slide file. With no Office app running, there is no live PowerPoint document to drive, and this is the condition for which pptx-author is intended. The component runs headless, which means that it writes a .pptx file to disk instead of operating an open PowerPoint document.

Each need in the example maps to one component: meeting-prep-agent for the briefing, investment-proposal for the proposal, and pptx-author for the .pptx file.